`client.beta.messages.create` is the Claude Python SDK method for fallback credit (beta), which bills a post-refusal retry on another model at cache read prices that differ by model. Anthropic's recovery example passes the beta header and `cache_control` on the original request and on every retry, and `token or anthropic.omit` lets one function handle calls with or without a token.

```python
def send(
    model: str, messages: list[BetaMessageParam], token: str | None = None
) -> BetaMessage:
    return client.beta.messages.create(
        model=model,
        max_tokens=1024,
        cache_control={"type": "ephemeral"},
        messages=messages,
        fallback_credit_token=token or anthropic.omit,
        betas=["fallback-credit-2026-07-01"],
    )
```